**Q: Suppose my request never says what the product is. Under the frontend-design skill from anthropics/claude-plugins-official, is Claude supposed to invent something and start designing right away?**

Not right away. When a brief doesn't identify the product or subject, the frontend-design skill tells Claude to identify it before designing and confirm with the client. Claude can offer a proposal made of one concrete subject, the design's audience and the design's primary job, using any remembered client preferences or context as a hint.

The subject matters because the skill treats its industry, subject matter, materials and vernacular as the origin of distinctive visual choices. Its example is that a design for a toy for girls aged 8–11 will look very different from a dashboard for financial analysts.